**Q: We're choosing a language for a new Claude API service and would rather avoid pre-release libraries. Which client SDKs carry a beta label?**

Of the eight client SDK languages for the Claude API, Rust is the one marked as in beta. The other seven are Python, TypeScript, C#, Go, Java, PHP and Ruby. A Rust team therefore does have an SDK to work with, but it should weigh the beta status against a preference like yours. If avoiding that label decides the matter, pick from the remaining seven. The overview of all the client SDKs is at `https://platform.claude.com/docs/en/cli-sdks-libraries/overview`.